A research preview MCP tunnel in claude.ai can be identified from its tunnel page. The page shows a **Beta** badge or **Beta token**, or it has no **Connect tokens** section. If you already have a tunnel like this, read the "Upgrading from research preview" guidance first, before following the Claude Enterprise steps for removing an MCP tunnel.